**Tool schemas already describe tools to Claude**

Tool schemas, the definitions supplied in a Claude API request's `tools`, render into the request by themselves. A paragraph in the `system` prompt that lists the same tools again and explains what each does adds nothing the request lacks; it only inflates the prefix, the leading part of the prompt. Such prose recaps should be deleted. Because the deletion edits `system`, apply it to new conversations only where the application allows, since a conversation already in flight would restart its prompt cache.